Dmitri wants to stop Claude Desktop from updating itself on contractors' laptops. Used to snake_case config files, he writes `disable_auto_updates: true` in the `desktop` block of a Claude apps gateway policy, where Claude Desktop settings are set directly. The gateway, on a recent Claude Code version, fails at boot.

Recent gateways accept most keys they don't know, but they still reject a likely typo of a key that can be set in the block, and the error suggests a name. The fix here is:

```yaml
desktop:
  disableAutoUpdates: true
```

A new choice in a known key's fixed list of values also fails at boot. In either case, Dmitri should ask whether the name or value is real in a newer Claude Desktop release. If it is, he upgrades the gateway to the latest release; if not, he corrects or removes it. Testing the policy reveals these failures before deployment.